**Q: Livestorm plugin for Claude: which use cases does it advertise?**

The Livestorm listing in the Claude marketplace shows five, each with one example prompt. Event & Session Management is illustrated by creating a product demo event with two sessions. Attendee Registration is shown by registering a batch of signups for a webinar. Engagement & Lead Scoring ranks registrants by engagement. Event Impact Analysis pulls attendance and registration numbers for a show-up rate. Team Management, the fifth, lists the team members who hold the admin role across a Livestorm organization.